**Fix the proxy once or fix it twice**

All outbound traffic from a hotel group's booking backend passes through an aging proxy that speaks TLS 1.2 and has P-384 switched off. The backend calls the Claude API to draft guest replies, and the engineer on call has one maintenance window to spend.

On December 18, 2026, Anthropic announced that the TLS certificates for the Claude API were changing to P-384 keys. A client or proxy using TLS 1.2 without P-384 was told to act right away in one of two ways: enable TLS 1.3 or enable P-384. TLS 1.3 was the recommended choice, and the same announcement stated that the Claude API will require TLS 1.3 in the future. Turning on P-384 under TLS 1.2 handles the certificate change but leaves that later requirement unmet, so the engineer should enable TLS 1.3 on the proxy.